# Code Review: The Classification Schema in the Finance Email Tracker

**Scope:** the TypeScript sample listener in the UI State and Components Specification of the email-agent demo (`anthropics/claude-agent-sdk-demos`). It extracts money details from an incoming email and adds them to a stored financial dashboard object named `state`.

The handler calls `context.callAgent` with three options: a prompt holding `email.subject`, `email.from` and `email.bodyText` cut to 1000 characters, the value `model: "haiku"`, and this schema:

```typescript
schema: {
  type: "object",
  properties: {
    isFinancial: { type: "boolean" },
    confidence: { type: "number" },
    amount: { type: "number" },
    category: { type: "string" },
    type: { type: "string", enum: ["expense", "income", "other"] },
    date: { type: "string" },
    description: { type: "string" }
  },
  required: ["isFinancial", "confidence"]
}
```

**Comment 1: the cast promises more than the schema.** The result is cast with `as FinancialClassification`, an interface that declares all seven fields as present. The schema requires just `isFinancial` and `confidence`. Later code relies on one of the optional five:

```typescript
const month = classification.date.substring(0, 7);
```

Should `date` be missing, that line throws. The handler's try/catch turns the exception into `executed: false` with the error message in `reason`.

**Comment 2: the `type` branches differ.** An `"expense"` goes into `state.expenses` and raises its category's `total` and `count`. An `"income"` item goes into `state.income`, and category totals stay as they were. Each stored item records `email.messageId` as its `source`, and the month's `net` is recalculated as income minus expenses.

**Comment 3: `"other"` still gets labeled.** Such an item enters neither list, yet the handler goes on to save state and apply the `Finance` and `Finance/<category>` labels.